**I've built tool loops for Claude before. For code execution, do I run the command Claude asks for and post back a `tool_result`?**

You don't. The code execution tool in the Claude Messages API is handled server-side: the API runs each command and feeds the output to Claude during the same request. Your application never executes that code and never sends `tool_result` blocks for code execution calls. The response shows the commands as `server_tool_use` blocks together with their results.

One case changes the timing. If Claude calls one of your client tools (the tools your own application runs) alongside code execution, the code execution result is delayed to a later response, arriving after you return `tool_result` blocks for your client tools. Even then, you aren't the one running the sandbox code.